**Q: I remember Zoom Contact Center's call logs and text message logs having a master scope as well as an admin one. Am I remembering correctly?**

You are. In the granular OAuth scopes reference that comes with the Zoom plugin for Claude (`anthropics/knowledge-work-plugins`), the "List voice call logs" and "List SMS logs" endpoints each appear twice, once with a scope ending in `:admin` and once with a scope ending in `:master`:

```
contact_center:read:voice_call_log:admin
contact_center:read:voice_call_log:master
contact_center:read:sms_log:admin
contact_center:read:sms_log:master
```

The other endpoints in the same Logs table have only an admin scope. Listing message history, for instance, is given only as `contact_center:read:messaging:admin`.